**500 organizations covered, 100 named: limits for large tenants**

A single Analytics API request with a tenant usage key (beta) in Claude for Government can cover no more than 500 organizations. A larger tenant has to pick which ones to read, listing at most 100 of them in the `organization_ids[]` parameter, and the response then omits every organization missing from that list. Going past 500 without narrowing the request produces status 400 with the code `too_many_organizations`.